A personal benchmark, as taught in Claude Academy's AI Fluency for Scientists (beta), is a repeatable way to measure whether AI is getting better at the tasks you care about. The course's reasoning is that new models come out often and their public scores say little about your own work. With your own benchmark ready, you can tell in minutes whether a newly released model is better at what you do, and you can decide in advance what you will do when it is.